**Q: I've invested in several private companies through SPVs. A syndicate lead is offering an allocation in Anthropic's next round the same way. Any reason this one is different?**

Yes. Anthropic does not allow special purpose vehicles (SPVs) to acquire its stock. Under the transfer restrictions in Anthropic's bylaws, any transfer of shares to an SPV is void. The prohibition also reaches financing rounds in both directions: offers to invest in Anthropic's future rounds through an SPV are prohibited, and so are SPV offers tied to its past rounds. An SPV allocation in the next round is exactly the kind of offer Anthropic prohibits, and the company does not recognize SPV-based interests in its stock. Take this as general information and get independent legal and financial advice before committing money.